**Separating planning from execution on Managed Agents**

To have an agent work out its approach before carrying it out on Claude Managed Agents, which is in beta, split the job across a pair of sessions. Start with a session devoted only to planning, then follow it with another session that executes the resulting plan. Your client arranges this sequence itself. The two-session pattern is the Managed Agents substitute for what the Claude Agent SDK provided automatically as plan mode.